**The Activity Feed and cleared attestations**

The Activity Feed records the clearing of an attestation on the Security posture page in claude.ai. The recorded activity does not indicate that the clear deleted a comment, although clearing irreversibly deletes any comment on the attestation, including one the member could not see. A save refused because of a hidden or unloadable comment is treated differently: the feed records no activity for it.